**Q: What does a single spend limit increase request look like when the Claude API lists it? I need to map it to table columns.**

In the example 200 response for `GET /v1/organizations/spend_limit_increase_requests`, an entry in `data` has ten fields: `id`, `actor`, `created_at`, `period`, `resolution`, `resolved_at`, `resolved_by`, `spend_summary`, `status` and `type`. With the three larger nested objects (`actor`, `resolved_by` and `spend_summary`) removed, the example reads:

```json
{
  "id": "id",
  "created_at": "2019-12-27T18:11:19.117Z",
  "period": "daily",
  "resolution": {"type": "decision"},
  "resolved_at": "2019-12-27T18:11:19.117Z",
  "status": "approved",
  "type": "spend_limit_increase_request"
}
```

Values such as `"daily"`, `"approved"` and `{"type": "decision"}` are sample values from that example. Note that `resolution` is an object, not a plain string.